The altimate-code CLI agent, a specialized command-line agent for dbt and warehouse work, has 100+ purpose-built data tools according to the Claude marketplace listing for the Altimate Code plugin. That listing groups what the tools cover as SQL analysis, column-level lineage, dbt build/test/run, warehouse profiling, FinOps and connectivity to databases. Altimate Code is the plugin that delegates work to this agent.